**Design note: adding a verbatim tail to an existing compaction loop**

**Background.** The application already runs on-demand compaction on the Claude API with Claude Opus 5.6: when the conversation grows too large, it requests a summary and replaces the history with the returned message. The proposal is to move to keep-tail compaction (beta, `compact-2026-09-04`), which leaves the newest turns unsummarized.

**Scope of the change.** Two places are edited. The compaction request receives only the older messages, and the swap appends the kept turns after the returned block. The `stop_reason` check, the handling for continuing from a summary and the requests made after the swap stay as written.

**Trigger.** In the Python SDK, size is measured from the latest `response`:

```python
conversation_tokens = response.usage.input_tokens + response.usage.output_tokens
```

Output tokens count because the next request resends that reply. Compaction starts when the sum passes a threshold placed near the real input budget. A second condition requires more turns in the conversation than the loop keeps, so there is always an older part to summarize.

**Tail length.** Retained turns are not shortened. Every additional one takes back some of the room that the summary freed, so the tail length is a trade between verbatim context and free space.

**Handling of kept turns.** They are resent exactly as stored in the history. Thinking blocks remain in place.

**Cut placement.** A tool call and its result must end up on the same side of the cut. The API rejects a compaction request when its final message is an `assistant` turn with a tool call still awaiting its result, so the cut selection has to avoid that position.